**Removing a path pattern from a Claude Tag domain entry**

Dropping one item from a list takes an update that contains only the items worth keeping. Say a Bundle's allow rule stores `^/docs/` and `^/blog/`, and the second should go. This Python request leaves the domain entry with `^/docs/` alone:

```python
import anthropic

client = anthropic.Anthropic()

domain = client.beta.organization.claude_tag.bundles.domains.update(
    "apr_01Tk7mWb4XcQ9dF2yLs8Vn3e",
    bundle_id="capp_011CZkZjLP1cWxj5EtMmdgbq",
    match={"path_patterns": ["^/docs/"]},
)
```

It works because the Claude Tag API, in beta for Claude Enterprise organizations only, replaces a stored `match` list with the one received. That behavior covers `path_patterns`, `methods`, and the other lists.